The `/v1/sessions/{session_id}/events` path carries session events in Claude Managed Agents (beta, header `anthropic-beta: managed-agents-2026-04-01`).

```
GET  /v1/sessions/{session_id}/events          ListEvents
POST /v1/sessions/{session_id}/events          SendEvents
GET  /v1/sessions/{session_id}/events/stream   StreamEvents
```

ListEvents returns a paginated list of events and serves polling. SendEvents submits events, such as a user message or a tool result. StreamEvents delivers events over SSE (server-sent events). In the Python and TypeScript SDKs the methods are `client.beta.sessions.events.list`, `send` and `stream`.